The hit list is the set of matches collected by searching a project for upgrade signals (strings like `completions.create` or `extra_headers`) at the start of an `anthropic` Python SDK 0.x to 1.x upgrade. It should be kept, because it does two jobs. During the work it acts as the checklist of edits. Once the edits are finished, the same searches are run a second time, and that repeat run is the verification of the upgrade.